**A colleague says our Claude Desktop gateway sign-in config with `inferenceGatewayOidc` is about to break and we have to migrate by some deadline. True?**

No, there is no deadline. Claude Desktop v2.7032.0 (2026-09-22) deprecated the gateway-only spellings for third-party (3P) deployments, meaning `inferenceCredentialKind: "interactive"` together with `inferenceGatewayOidc` and `inferenceGatewayOidcAuthFlow`. The deprecation came with no end date, and those spellings keep working. The same release added `inferenceCredentialKind: "external-idp"`, which signs users in through your organization's OpenID Connect identity provider and is configured with the shared `inferenceIdpOidc` and `inferenceIdpAuthFlow` keys. Those shared keys apply to both the gateway and Bedrock providers, whereas the older ones cover only the gateway. Your existing configuration continues to sign users in.